Create External Key (beta) on Claude Platform on AWS creates an organization-owned external key config through a SigV4-signed POST. The complete curl command combines the regional hostname, the content type and version headers, the signing options, the session token, the workspace ID and a JSON body. The `user_profile_id` binding in the body cannot be changed later.

```bash
curl https://aws-external-anthropic.$AWS_REGION.api.aws/v1/organizations/external_keys \
    -H 'Content-Type: application/json' \
    -H 'anthropic-version: 2026-10-21' \
    --aws-sigv4 "aws:amz:$AWS_REGION:aws-external-anthropic" \
    --user "$AWS_ACCESS_KEY_ID:$AWS_SECRET_ACCESS_KEY" \
    -H "x-amz-security-token: $AWS_SESSION_TOKEN" \
    -H "anthropic-workspace-id: $ANTHROPIC_AWS_WORKSPACE_ID" \
    -d '{
          "provider_config": {
            "kms_arn": "arn:aws:kms:us-east-1:111122223333:key/abcd1234-5678-90ab-cdef-000011112222",
            "type": "aws"
          },
          "user_profile_id": "uprof_01SDCCSbTxrXDpWc1phhtcfK"
        }'
```